**What do I put in the `thinking` field for Claude Opus 5.6? Do I have to switch it on?**

You don't have to switch anything on. Claude Opus 5.6 (`claude-opus-5-6`) runs adaptive thinking on every Messages API request, and two request forms are valid. You can leave the `thinking` parameter out, or you can send it with the type `"adaptive"`. Both give you adaptive thinking, and breaking this rule can return a 400 error. The C# and Go SDKs spell the field `Thinking`. The explicit form looks like this in Python:

```python
client.messages.create(
    model="claude-opus-5-6",
    max_tokens=16000,
    thinking={"type": "adaptive"},
    messages=[{"role": "user", "content": "..."}],
)
```

Delete the `thinking` line and the request is still valid, with adaptive thinking still active.